# Retry or repair: two kinds of Claude Code error

Some Claude Code errors clear when you repeat an action, and others need a change from you first.

**Errors you repeat.** In an SSH session in the Desktop app, `Claude Code is missing on the remote host` and `Couldn’t start Claude Code on the remote host` belong here: resending your message or selecting **Try again** triggers a reinstall on the remote machine. A timing message from `/rewind` fits as well. Shortly after `/branch`, file backups may still be copying into the new session, so a code restore can report `The file backups are still being copied. Nothing was changed. Try again in a moment.` Choose the same point in `/rewind` once more.

**An error you read, then repeat.** For `Couldn’t create a worktree on <host>`, also in Desktop SSH sessions, find the cause in the error card's details. Then send a message or select **Try again**.

**Errors you repair.** `Couldn't restore N files: the backup is missing or the file can't be written` sends you to version control for those files, after you make them writable. An MCP config entry that `declares type "claudeai-proxy", which only claude.ai connectors use` has to be removed from the config. A platform mismatch reads `Claude Code could not be started from <command>: it is the <system> build, and this computer needs the <build> build`. Install the VS Code extension package for `<build>`, unless you set `claudeCode.claudeProcessWrapper`, in which case point that setting at a program built for `<build>`.